Joining a session called "test-session" under the user name "Linux Bot" is how the partner-built Zoom plugin's Video SDK example for Linux, in Anthropic's knowledge-work-plugins repository, shows its bot being started. The third argument is the JWT token generated from the SDK credentials, held in `$JWT_TOKEN`. Ahead of that launch, the SDK's library folder is added to the library search path:

```bash
JWT_TOKEN="your.jwt.token.here"
cd ../bin
export LD_LIBRARY_PATH=$LD_LIBRARY_PATH:../lib/zoom_video_sdk
./ZoomVideoSDKBot "test-session" "Linux Bot" "$JWT_TOKEN"
```

The program invoked on the last line is `ZoomVideoSDKBot`.